**We're out of purchased seats. I assumed that inviting someone through the API would just buy another one, and that I could pick the seat tier in the request. Is that right?**

Neither assumption holds. On plans that draw members from a finite pool of purchased seats, the Claude API's Create Invite endpoint (`POST /v1/organizations/invites`, beta organization API) picks the seat for you: the invite automatically consumes one from the lowest tier that still has availability. The request has no seat-tier parameter, so you can't ask for a particular tier. If every seat is taken, the endpoint does not purchase a new one. It rejects the request with a 400 error, so an invite script for such a plan should handle that failure.